`useVideoState()` manages video capture state and controls in `@zoom/videosdk-react`, the React SDK for the Zoom Video SDK. It returns `isVideoOn`, `toggleVideo` and `setVideo`. Calling `toggleVideo({ fps: 30 })` switches video on or off, whereas `setVideo(true, { fps: 15 })` sets the state explicitly. Both functions accept an `fps` option.

```tsx
const { isVideoOn, toggleVideo, setVideo } = useVideoState();

<button onClick={() => toggleVideo({ fps: 30 })}>
  {isVideoOn ? 'Turn Off Video' : 'Turn On Video'}
</button>
```